Workload Identity Federation environment variables sit in the middle of the first-match-wins credential order of the Anthropic CLI (`ant`). Directly above them is a profile named by `--profile` or `ANTHROPIC_PROFILE`. Below them come the platform settings, in this sequence: Claude Models on Google Cloud (Anthropic managed), Claude Platform on AWS, Microsoft Foundry (`ant` 2.6.0 or later) and Amazon Bedrock (`ant` 2.15.0 or later). Federation therefore loses to a named profile and beats every platform.